A per-user override in the Spend Limits API for Claude Enterprise pins one member to a specific spend limit, regardless of what that member would otherwise inherit from a group, seat tier or organization default. It is set with `POST /v1/organizations/spend_limits`. Removing it with `DELETE /v1/organizations/spend_limits/{spend_limit_id}` returns the member to the inherited limit. If there is none to inherit, the member is left unlimited.